# Worked example: preparing Claude Code 2.0.60 for an automated workflow

A developer running version 2.0.60 of Claude Code, Anthropic's agentic coding tool, wants to use it from a script. She goes through the options that recent releases added.

**Step 1: end idle runs.** Her script uses SDK mode and should not stay open once work stops. She sets `CLAUDE_CODE_EXIT_AFTER_STOP_DELAY`, an environment variable added in 2.0.35 that exits SDK mode automatically after a specified idle duration. She also notes that 2.0.35 migrated `ignorePatterns` from project config to deny permissions in the localSettings.

**Step 2: pick an agent.** The `agent` setting from 2.0.59 gives the main thread one agent's system prompt, tool restrictions and model. For a run that needs a different agent, the `--agent` CLI flag overrides the setting for that session.

**Step 3: turn off slash commands.** A flag added in 2.0.60 disables all of them:

```bash
claude --disable-slash-commands
```

**Step 4: manage MCP servers interactively.** In a separate session with slash commands available, she can use the quick toggles for MCP servers that 2.0.60 enabled:

```
/mcp enable [server-name]
/mcp disable [server-name]
```

**Step 5: know what else changed.** In 2.0.60, "Co-Authored-By" commit messages began to include the model name, and Fetch was updated to skip summarization for pre-approved websites. That release also added background agent support, in which agents run in the background while the user keeps working.